**`earlier_results` in `claude -p` JSON output**

`earlier_results` is an array in the output of `claude -p --output-format json`, available in Claude Code v2.1.353 or later. It lists Claude's answers from earlier turns as strings, oldest first, and appears only when Claude answered in an earlier turn. It matters when background work, such as a background command, starts another turn, because `result` can then hold only a short follow-up.

```bash
claude -p "Run the test suite in the background and report the result" \
  --allowedTools "Bash" \
  --output-format json \
 | jq -r '.earlier_results[]?, .result'
```